Agents that work for hours or days where they once ran for minutes, orchestration models that drive fleets of sub-agents in parallel, and effectively infinite context achieved with scaffolding around the model: these are one CTO's expectations for where model capability goes in 2026. His company already had an internal experiment running against each of the three when Anthropic profiled it in a customer story. The forecast is Kay Zhu's, and it shapes what Genspark is building next.